UpdateSession rejects `vault_ids`. In the Claude Managed Agents beta, that field identifies the vaults, the resources that hold credentials, for a session, and it is create-only.

```
POST /v1/sessions                 CreateSession: vault_ids is passed here
POST /v1/sessions/{session_id}    UpdateSession: vault_ids is rejected
```

Other properties, such as a session's `title` and `metadata`, remain editable through UpdateSession. The vault list is not among them, so it has to be correct in the request that creates the session.